**"Terms of Service Updates" was a summary only**

The Claude Help Center article "Terms of Service Updates," which covered Anthropic's Consumer Terms of Service update effective April 15, 2024, offered only a summary of key changes. It listed four items in brief: clarity, the "Provider" definition, software updates, and open source. Before giving that list, Anthropic encouraged users to read the updated Terms of Service in full.